# Review: a draft setup note for the Claude Code VS Code extension

A teammate drafted this note for new hires who run Claude Code in VS Code:

```text
1. Turn on claudeCode.newLook, then reload one window.
2. If the design stays the same, uncheck the box and check it again.
3. Turn off lockEditorGroups to unlock your editor groups.
4. Raise chat.fontSize to enlarge only the prompt box.
5. Configure hooks separately for the extension and the CLI.
```

**Line 1** is incomplete. New Look changes the design of the chat panel and sessions list. With extension version 2.1.333 or later, search VS Code's settings for `claudeCode.newLook`, select the **User** tab, check the box, and run **Developer: Reload Window** from the Command Palette in each open window. Before v2.1.335 the control is a dropdown with **On** (`true`) and **Off** (`false`).

**Line 2** names the wrong remedy. If the box is checked and a reload changes nothing, update VS Code and the extension, then reload again.

**Line 3** promises too much. The extension locks a new editor group when a conversation's tab opens in it, sending files elsewhere. Turning off `lockEditorGroups` prevents new locks only, and locked groups remain locked until you unlock them.

**Line 4** understates the reach. `chat.fontSize` sets the pixel size of both the conversation text and the prompt box, and code blocks and tool output scale with it. `chat.fontFamily` sets the font of the conversation text and prompt box. Both need VS Code 1.104 or later.

**Line 5** is mistaken. The extension shares hooks, permission rules and environment variables with the Claude Code CLI. Set them in `~/.claude/settings.json`, share them with the team, or use managed settings for an organization.